A build engineer supports two teams embedding Zoom in Windows software. One team works in Visual Studio project files, the other uses CMake, and both need the platform flag switched on so that the SDK's Windows-only methods appear.

The Zoom plugin's build-errors guide, part of Anthropic's knowledge-work-plugins repository, shows how to define `WIN32` for a Zoom Windows SDK project in each tool. In a Visual Studio `.vcxproj`, it goes in the preprocessor definitions:

```xml
<PreprocessorDefinitions>WIN32;_DEBUG;_CONSOLE;%(PreprocessorDefinitions)</PreprocessorDefinitions>
```

In CMake, it is added to the target, with `YourTarget` replaced by the real target name:

```cmake
target_compile_definitions(YourTarget PRIVATE WIN32)
```

The definition matters because the SDK uses `#if defined(WIN32)` to conditionally include platform-specific methods, and leaving it out means missing required methods or declaring methods that the interface lacks.